**Q: I'm writing an error handler for the Claude Workspaces API. For `workspace_policy_violation`, the `field` value is always `external_key_id`, so I can hard-code that, right?**

No, don't assume that. The error's details object, `WorkspacePolicyViolationErrorDetails`, includes a `field` of type `WorkspacePolicyField`. It names the request field that the broken Workspace Policy rule applies to. The documented value is `"external_key_id"`, so the details can look like this:

```json
{
  "error_code": "workspace_policy_violation",
  "field": "external_key_id"
}
```

However, Anthropic's API reference warns that other values may be returned. Your handler can have a specific branch for `"external_key_id"`, but it also needs a fallback for values it does not recognize. The error message, which says which rule was broken, is useful in that fallback.